**Q: I administer our Files.com site, and I believe the Claude connector has tools for looking at logs and automations, not just files. Can you confirm, and tell me what they're called?**

Yes, it has them. The Files.com MCP connector's listing in the Claude marketplace names two tools for logs, `List_Action_Log` and `List_Api_Request_Log`. Automations also have two, `Find_Automation` and `List_Automation`. One further tool, `Find_Remote_Server`, is named for remote servers. All five of these names begin with either `Find` or `List`, which sets them apart from the connector's `Create` and `Delete` tools for objects such as users, groups and bundles. Note the exact capitalization in `List_Api_Request_Log`, where the second word is written `Api`.